A Messages request that worked yesterday with a given `file_id` now fails before inference begins, and fetching the file's content returns a 404 from `GET /v1/files/{file_id}/content`. Both symptoms match a file that has expired in the Claude Files API. To check, read the file's metadata, which stays available for up to 30 days after expiry, and see whether its `expires_at` timestamp lies in the past.